**engine.py (Claude Cookbook content moderation guide)**

`engine.py` is the Python rule engine of the Claude Cookbook guide "Content policy enforcement with Claude", about 200 lines long. It is a pure function of three inputs: the rules, the fields extracted from the content, and the placement context. It calls no model and performs no I/O. A compliance team can therefore unit-test it, and two identical pieces of content can never receive different verdicts.

```python
from engine import evaluate, validate_document
```